# Letting the API discard invalid thinking for you

Before asking the Claude API to clear invalid thinking blocks from a `claude-opus-5-5` request, check two things. If thinking is turned off in your requests, or if what you changed was taking out injected text, personal data or a secret, delete the thinking yourself. Otherwise the "bound to a different conversation" 400 error stops once you add the beta header `anthropic-beta: thinking-binding-controls-2026-08-01` and this body field, whose `type` is `"adaptive"`:

```json
{"thinking": {"type": "adaptive", "block_binding": {"prefix_mismatch_behavior": "drop_block"}}}
```

The preserved-thinking setting at work here is `prefix_mismatch_behavior`, nested under `thinking.block_binding`.